**Deleting a session: what goes with it**

Deleting a session on a self-hosted Claude Managed Agents server removes the session's outputs too, so downloads through the preview Files API come first. Extra care applies when the wait for `session.files_synced`, the preview event that signals a turn's outputs have been copied, ended at its time limit. The server might not have finished copying. Confirm that every file is in hand, and only then delete the session.